**Saving time and context with Claude Code subagents**

Three subagents, each changing the same pattern in its own file, finish in about the time a single one would need, according to Anthropic's Claude Code subagents guide, which calls this "parallel modifications." Context can be saved as well. When a feature is going into unfamiliar code, sending a subagent to investigate first brings back a condensed summary rather than twenty raw files. Anthropic's name for that approach is "research before implementing."